**Workspace membership in `anthropic_federation_rule`**

`anthropic_federation_rule`, a resource in the public beta Anthropic Terraform provider, mints OAuth access tokens for a target service account, each scoped to one workspace. For rules enabled via `workspace_ids` or `applies_to_all_workspaces`, the target service account must be a member of the workspace that the token is scoped to. The service account is implicitly a member of the default workspace. Rules that carry only the legacy `workspace_id` binding do not enforce this membership check.